CMEK, short for customer-managed encryption keys, lets a Claude Enterprise organization encrypt covered data, such as chat content and chat attachments, with its own key. Adding the key doesn't necessarily start that coverage at once, because the key takes effect up to a day after you add it. Data written before the key takes effect is treated as existing data and is encrypted with Anthropic's key.